**Connected sessions after switching SSH clients in Claude Desktop**

Suppose a user has an SSH remote session open through Claude Desktop's built-in SSH client, and an administrator then switches the app to the device's OpenSSH client. The open session stays on the built-in client, and only connections made afterward use OpenSSH. That is how Claude Desktop 1.52386.0 or later treats any edit to `sshTransport`, the setting that chooses the client.